A manufacturer of industrial pumps blocks outbound traffic by default and sends what remains through a forward proxy. An engineer wants claude.ai to reach the internal parts-catalog MCP server and must file a request with the network team before deploying anything.

For a Claude Enterprise MCP tunnel, the request has three parts. First, the firewall must allow DNS and outbound connections on TCP 443 to the required hostnames. Second, if the organization has an IP allowlist, an Owner must add the egress address of the deployment or of its forward proxy. Third, because this network has a forward proxy, the engineer completes the forward proxy setup before installing the tunnel stack.

The proxy setup can be skipped if it was already done for this install, or when adding a host by copying the first host's files.